A legal operations specialist is asked to explain how the team's investigation memos get organized and how witness credibility is weighed. He opens the file for the memo command and finds only a few short instructions, with no outline and no framework.

The detail is kept elsewhere. In the `employment-legal` plugin of Anthropic's claude-for-legal repository, the investigation-memo skill begins by telling Claude to load a separate reference skill named `internal-investigation` and run its Mode 4, titled "Draft or update memo". That reference skill holds the detailed memo structure, the credibility-assessment framework and the update rules. The investigation-memo skill says to load it before doing substantive work.

To answer the question he was given, the specialist should read `internal-investigation`. The command `/employment-legal:investigation-memo [matter name]` is the entry point that leads Claude there.